The **Owner** role allows every action on claude.ai's Security posture page, from attesting to turning the page off, but it offers no exemption from refused saves. The page can refuse to save an attestation because of the comment that goes with it. Such refusals are independent of role, so an Owner, a Primary owner, and a member with the custom role setting **Can manage** all face the same ones.